Over a year, Chloe's instructions for her agent's database migrations have swollen to include every error code, table definition and historical quirk, all in one file. Most migrations need only the first few paragraphs, and she wonders whether the agent reads just the relevant part.

With Agent Skills, it does not pick out portions. Once an agent has decided to activate a skill, it loads the entire `SKILL.md` file. Authors should therefore consider splitting longer content into referenced files. Chloe keeps the core steps in `SKILL.md`, moves the detailed tables into the skill's `references/` directory, and links to them with a relative path from the skill root:

```markdown
See [the reference guide](references/REFERENCE.md) for details.
```

Files in `references/` are loaded on demand, so activation brings in the short main file and the detail arrives only when required.